**I just came across the Versine plugin for Claude. Am I right that it's meant for casual things, like paying a friend back for dinner?**

Yes, that is the intended use. Versine's listing on the Claude marketplace describes the plugin as a way for Claude to handle everyday money with the people you know. It gives three examples: settling up after dinner, asking a friend to pay you back, and setting up a payment that repeats every month.

Those examples run in both directions, since you may be the one who owes or the one who is owed, and they cover both one-time and monthly payments. The listing also states that you approve every payment yourself in the Versine app.